# How to gate an MCP Inspector load test on "no worse than last time"

The MCP Inspector can call a server's tool repeatedly with `--method tools/call --load` and report latency and error rates. An absolute threshold, such as a fixed p99 limit, has to be chosen by hand and chosen again whenever the server changes. A baseline comparison avoids that work: you keep the summary of one run and measure later runs against it.

**Step 1. Save a summary on the release.**

```bash
mcp-inspector --cli <server> --method tools/call --tool-name search \
  --tool-arg query=mcp --load --load-duration 30 --format json > baseline.json
```

**Step 2. Repeat the same run on each change.**

```bash
mcp-inspector --cli <server> --method tools/call --tool-name search \
  --tool-arg query=mcp --load --load-duration 30 \
  --load-baseline baseline.json --load-max-regression 10%
```

This version fails if anything is more than 10% worse than the saved run.

**Step 3. Read the comparison.** After the summary, the Inspector writes one line per figure to stderr. `--quiet` drops those lines. Four figures appear:

- p50 latency of the successful calls, by relative change
- p99 latency of the successful calls, by relative change
- `okThroughput` (successful calls per second), by relative change
- the error rate, in percentage points

The error rate is treated differently because a healthy baseline usually has an error rate of `0`, and any relative change from zero is infinite.

**Step 4. Decide whether it should fail the job.** With `--load-baseline` alone, the comparison is only a report. Adding `--load-max-regression` sets a budget, and a figure that is worse than the baseline by more than that budget exits `10` with the code `load_regression`. If the run also sets absolute thresholds, those are judged first.